**Keys in the Restricted profile**

The Restricted security profile, an example configuration of Claude Desktop on third-party (3P) for regulated environments, uses these keys:

| Key | Value |
| - | - |
| `deploymentOrganizationUuid` | `<your-org-uuid>` |
| `deploymentMode` | `3p` |
| `disableDeploymentModeChooser` | `true` |
| `disableNonessentialTelemetry` | `true` |
| `disableNonessentialServices` | `true` |
| `isLocalDevMcpEnabled` | `false` |
| `isDesktopExtensionEnabled` | `false` |
| `allowedWorkspaceFolders` | `[{"path":"~/Documents/Claude"},{"path":"~/Claude/Projects"}]` |
| `allowedEgressHosts` | `["*.example.corp"]` |
| `otlpEndpoint` | `<your-collector>` |

Placeholders and example values are replaced with the organization's own. On a Claude apps gateway, or before Claude Desktop 19.28495.0, `allowedEgressHosts` is written as `coworkEgressAllowedHosts`.